# Briefing: Mintlify and Claude

**The company.** Mintlify is a developer documentation platform whose customers include Coinbase, HubSpot and Perplexity. Anthropic published a customer case study describing how Mintlify uses Claude.

**Where Claude is used.** According to that case study, Claude appears in three places at Mintlify. An AI assistant on customers' documentation sites answers developers' questions. An automated agent keeps those customers' docs synchronized with changes to their code. Inside the company, Mintlify's engineers build the product with Claude Code.

**Who reads the documentation.** Anthropic's case study states that Mintlify documentation sites receive as many requests from AI agents as they do from human developers.

**Reported results.** The case study listed four headline figures that Mintlify achieved with Claude:

- The AI assistant resolved 67% of documentation queries without human intervention.
- Engineering code output per engineer increased 3-4x.
- Documentation bugs and outdated content fell by 40%.
- Time-to-market for new features was 50% faster.

Two of these figures concern documentation, namely the resolution rate and the drop in bugs and outdated content. The other two concern Mintlify's engineering output and the speed of its feature delivery.

**Work in progress.** When the case study was written, Mintlify was building multi-repository documentation orchestration, intended to maintain consistency across related codebases. It was also exploring what it called proactive documentation intelligence, meaning the identification of documentation gaps before they become support issues. The first was described as under construction and the second as under exploration.